A bound Σₖ Xₖ = O(1) can look too hard when the absolute values |Xₖ| sum to O(K). If Weyl equidistribution, or another orthogonality or equidistribution argument, makes the mean of Xₖ over the varying parameter exactly zero, then Σ Xₖ is a fluctuation sum. The difficulty is √K terms or better instead of K terms of size 1, and the goal can be restated, for example as Var = O(1). Splitting Xₖ into mean and fluctuation before giving up is Pattern 22 in Anthropic's math-olympiad verifier patterns, "Absolute-sum gives O(K); compute the mean first".